Mei, an operations lead at a university, pulled a first-quarter report of Claude project activity ending on March 31 and noticed that the last day of the quarter was missing.

On the Claude API's beta Get Chat Project Usage endpoint (Claude Enterprise plan, key with `read:analytics`), `ending_date` is exclusive, so covering March 31 takes `ending_date=2026-04-01`. The parameter is a UTC date in YYYY-MM-DD format and is valid only together with `starting_date`, the inclusive start of the range. It can be at most today and at most 366 days after `starting_date`. If Mei omits it, it defaults to today. That default is resolved once, when the first page is served, and reused for the remaining pages of the sequence.

```bash
curl "https://api.anthropic.com/v1/organizations/analytics/apps/chat/projects?starting_date=2026-01-01&ending_date=2026-04-01" \
    -H 'anthropic-version: 2026-10-21' \
    -H "Authorization: Bearer $ANTHROPIC_API_KEY"
```